Round numbering in an eval hill-climbing loop starts with the unmodified app. The baseline run of the Claude-powered app against the fixed eval counts as round 0, the first variant with a change applied is round 1, and the second is round 2. Reading 1 as "the baseline" would credit the wrong run. This numbering applies to `best.round`, the field in the loop's `_state.json` file that identifies which round is currently best.